Reach, views, engagement, follower growth and the watch time of Reels are among the social media measures that can be reported on from Claude through Windsor.ai. The plugin whose Claude marketplace listing names these metrics is Windsor.ai for Social Media, which also publishes and manages organic social content.